A site reliability engineer at a logistics company is drafting a runbook. She wants one entry for every kind of failure that can be reported when an automated agent halts, and she needs the complete list.

She finds it in the Anthropic Terraform provider's `anthropic_beta_deployment` data source. A deployment is a configured instance of an agent, and `paused_reason.error.error` holds the failed run's error when one is paused for an error. That read-only attribute has 14 variants:

- `agent_archived_error`
- `environment_archived_error`
- `environment_not_found_error`
- `file_not_found_error`
- `mcp_egress_blocked_error`
- `memory_store_archived_error`
- `organization_disabled_error`
- `self_hosted_resources_unsupported_error`
- `session_resource_not_found_error`
- `skill_not_found_error`
- `unknown_error`
- `vault_archived_error`
- `vault_not_found_error`
- `workspace_archived_error`

Her runbook gets 14 headings, one per name. The provider is in public beta and may have breaking changes, so she notes that the list should be rechecked after upgrades.